**Five mistaken beliefs about preserved thinking on Claude Fable 5.2**

Claude Fable 5.2 binds each `thinking` block, through its `signature`, to the `system` prompt, `tools` and messages that came before it, and the Claude API verifies the match when the block is replayed. The corrections below hold for every model with preserved thinking.

*"After a server-side threshold compaction, anything can change."* A threshold compaction block restarts the check on `messages` alone. The `system` prompt and the `tools` are still checked on the far side of it.

*"The summarizer always sees the earlier reasoning."* That depends on the kind of server-side compaction. Threshold compaction with custom `instructions` (your own summarization prompt) summarizes without the earlier thinking. The summarizer for on-demand compaction (beta `compact-2026-09-04`) reads it every time.

*"Any model can write the summary at no risk."* Threshold compaction offers no choice: the model named in the request writes it. An on-demand compaction request can name another supported model, with a condition attached. Thinking in the kept turns remains valid only when each compaction request made since that thinking was produced ran on a model with preserved thinking.

*"Deleting one unhelpful thinking block loses only that block."* Taking a block out of the middle fails the block that follows the gap, and all the later ones too. Reordering blocks has the same effect.

*"Good reasoning can be copied into a new conversation."* It cannot be carried over. A branch keeps the reasoning when it replays the history unchanged up to the fork. Every other new conversation starts from a summary.